An admin at a board-game publisher approved a co-developer's organization so that its Claude key would work in an agent's sandbox, yet a session that had been running since morning behaved as before.

That is expected in Claude Managed Agents (beta): sandboxes that are already running don't get a change to the trusted organizations list. The full procedure, carried out by someone with the admin role in the session's organization (the one running the session), is:

1. Find the ID of the organization that owns the credential.
2. On the Claude Console's Security page, add it under **Trusted organizations for sandboxes**, which holds up to 20.
3. Start a new session.

The co-developer has nothing to do on its side. Malicious sandbox code can send data to a trusted organization, so only fully trusted ones belong there, and some organizations, such as those with HIPAA readiness on, can't use the list.